`otlpContentCapture` is a managed configuration key for Claude Desktop that lists content capture categories. It shipped in v1.15962.0 (2026-06-25) with the type `enum[]`, meaning an array whose items come from a fixed set. That name is the MDM (mobile device management) key for plist or registry deployment. In JSON for local-file or bootstrap remote configuration, the same setting is the array `otlp.contentCapture`. The five accepted values are `userPrompts`, `assistantResponses`, `toolDetails`, `toolContent` and `rawApiBodies`.

```json
{
  "otlp": {
    "contentCapture": [
      "<userPrompts|assistantResponses|toolDetails|toolContent|rawApiBodies>"
    ]
  }
}
```